Commuters use a study-notes app on trains, where the connection comes and goes. Its transcript of the agent's work ends up with holes, and a first attempt at reloading history made some lines appear twice.

The live event stream of a Claude Managed Agents session doesn't replay what a client missed, so the stream and the event list have to be consolidated. Run this sequence on every connection, the first one included:

1. Open the stream with `GET /v1/sessions/{id}/events/stream`.
2. Fetch the history with `GET /v1/sessions/{id}/events`.
3. Dedupe the two by event ID.
4. Proceed with normal handling.

The fetch fills the holes, and the ID check removes the repeats. Skipping the sequence risks more than a patchy transcript: if the stream drops while a tool call is waiting for the client's confirmation or result, the session deadlocks.